# Which List User Activity numbers are exact over a date range?

List User Activity (`GET /v1/organizations/analytics/users`; Claude Enterprise plan, API key with the `read:analytics` scope) can report one `date` or a span that begins at `starting_date`. The second form is date-range mode, and in it some counts are exact while others are estimates. Check a field against these two groups before quoting it.

**Exact in date-range mode**

- *Creation counts.* `design_metrics.distinct_projects_created_count` (Claude Design projects created) and `chat_cowork_unified_metrics.chat.distinct_artifacts_created_count` (artifacts created in chat while Chat and Cowork unified, meaning Cowork's features inside claude.ai chat, was turned on) are examples. Each creation falls on exactly one day, so daily counts cannot overlap and adding them gives the exact total for the window.
- *`distinct_user_count`.* On rollups requested with `group_by[]`, this is recomputed as an exact distinct count of the group's active members over the window and is never a sum of daily values. Per-user rows leave it null.

**Approximate in date-range mode (typical error under 2%)**

- `design_metrics.distinct_projects_used_count` and `design_metrics.distinct_session_count`.
- `cowork_metrics.sessions_with_file_edits_count`, the distinct Cowork sessions containing at least one successful file-edit tool call. It is also null while the organization does not have the file-edit metrics enabled.
- `chat_cowork_unified_metrics.chat.distinct_connectors_used_count`, the same measure as `chat_metrics.distinct_connectors_used_count` but for activity under Chat and Cowork unified.

Every field in this second list is null on aggregated rows where a distinct count cannot be computed.

**Choosing.** For an exact monthly Claude Design figure, report projects created. Projects used and sessions answer questions about engagement, but label them as approximate. For a group's headcount over a month, request the month as one range and read `distinct_user_count`.